The ad-manager skill's diagnostics reference, in Anthropic's Small Business plugin, addresses the case where ad metrics look fine but the business's phone is quiet. Its advice is "Trust the phone." It then names three things to check: whether the lead form is broken, whether leads are going to a mailbox nobody reads, and whether the tracking is double-counting.